Fetched URLs and request metadata might be stored by the website that Claude read, under that publisher's own policies, while the page content travels back in the Claude API response. This caveat accompanies a tool that is otherwise eligible for Zero Data Retention (ZDR), subject to restrictions on Covered Models and on the versions that use dynamic filtering (`web_fetch_20260209` and later, excluded from Legacy ZDR and EFS ZDR by default). That tool is web fetch.